**I assumed third-party clouds lag far behind the Claude API on adaptive thinking. How much model coverage do I give up on Google-managed Google Cloud or Anthropic-hosted Foundry?**

One model. For adaptive thinking, where Claude sets its own amount of reasoning per request, the Messages API list on Claude Models on Google Cloud (Google managed) and on Microsoft Foundry (hosted on Anthropic) matches the Claude API list except that Claude Mythos Preview is absent. The Claude API names 18 models, and these two platforms name the other 17, including Claude Fable 5.2, Claude Mythos 5.2, Claude Opus 5.6, and Claude Sonnet 5.6. Your assumption is closer to true for Microsoft Foundry (hosted on Azure), which lists only 7 models.